**Q: What will Claude ask me when the Discover phase of oncall-kit setup finishes?**

At the Phase 0 gate of Anthropic's oncall-kit `oncall-setup` skill, Claude is to post the capability map, which shows the connected tool bound to each capability, and ask three numbered things. First, confirm or correct each binding. Second, name any alert channels it couldn't discover. Third, say how an incident is declared on the team today: thread convention, per-incident channel, pager object or ticket. The third question is mandatory even if it was answered earlier, because, in the skill's words, "a guessed declaration convention poisons everything downstream." Claude is told not to proceed at that point.